**One channel needs more than the rest**

The on-call engineers at a streaming startup work in `#incidents`, and they want the Slack assistant to reach a monitoring service that no other channel has a use for. Wen, the platform administrator, wants to extend that channel alone.

Claude Tag, Claude working in Slack on Team and Enterprise plans, lets a single channel have more access than the default. Wen goes to `claude.ai/admin-settings/claude-tag` and does the following:

1. Opens the `#incidents` page from the **Channels** tab.
2. Clicks **Add** under **Claude's access** on that page.
3. Picks what to add, such as **Connector**, **Domain**, or **Bundle**.

A connector suits a service Claude connects to with credentials, and a bundle is a named set of connectors, repositories, domains, plugins, and instructions. The channel's own access adds to what it inherits, so `#incidents` keeps its existing access.